**The MCP Extension Support Matrix**

The Extension Support Matrix is a page in the Model Context Protocol (MCP) docs that shows which MCP clients support each official MCP extension. It lists clients as rows and extensions as columns. The community maintains the matrix. Anyone who notices an inaccuracy, or who wants to add or update an entry, submits a pull request to the `modelcontextprotocol/modelcontextprotocol` repository on GitHub, at https://github.com/modelcontextprotocol/modelcontextprotocol/pulls.